Jonas, a research assistant, told Claude Code to collect opening hours from several library websites. The very first browser step failed with "No tab available", and he wondered whether something needed reinstalling.

Nothing so drastic is called for. In Claude Code's Chrome integration, where Claude opens new tabs for browser tasks through the Claude in Chrome extension, "No tab available" means Claude tried to act before a tab was ready. It is a timing problem, and the fix is to ask Claude to create a new tab and retry. Jonas can simply type a prompt such as:

```text
Create a new tab and try collecting the opening hours again.
```

Claude then gets a tab to work in and can repeat the step that failed.